**Q: My README ends a sentence with `mcp-name: io.github.username/database-query-mcp.` and the name is spelled correctly. Why doesn't the MCP Registry accept it?**

The final period is the culprit. When the MCP Registry (in preview) verifies ownership of a PyPI or NuGet package for a Model Context Protocol (MCP) server, the `mcp-name:` token in the README must be followed by a boundary. Four things count as one: a newline, whitespace, an HTML tag, or the comment close `-->`. Trailing characters glued directly to the token, as in `…/database-query-mcp.`, prevent the match.

Move the token to a line of its own, or wrap it in `<!-- … -->`:

```markdown
<!-- mcp-name: io.github.username/database-query-mcp -->
```

The name must still match the server name in `server.json`.